**Forwarding `cursor` and `eventId` to the MCP client**

`cursor` and `eventId` are two webhook body fields that SEP-3415, the MCP Events Extension proposal of 2026-10-05, requires an endpoint to pass along. The endpoint MUST make both available to the consuming client through whichever channel it uses to forward events. Recovery on resubscribe relies on the client having received and persisted the cursor, its resume position. For event types without replay support, the server MAY send `cursor: null`, and then the client has no recovery point to store.